The Isometric plugin for Claude, from the agentic certification platform Isometric, lists 13 tools on its Claude marketplace page. In the order shown there, they are `how_to`, `isometric_docs_get`, `isometric_docs_list`, `me`, `openapi_documents_get_object`, `openapi_documents_list_objects`, `protocols_analyze`, `protocols_get_content`, `protocols_get_metadata`, `protocols_list`, `skills_get`, `skills_list`, and `submit_feedback`.